The quote-build skill in Anthropic's Claude for Manufacturing plugin applies margin in Step 6 of its workflow, following the plant's configured rules. Margin is shown as its own line and never buried, because an estimator who is negotiating needs to see exactly how much room they have. The margin line belongs on the internal cost-basis sheet that the estimator keeps, and it never appears on the customer-facing quote.